**How do I safely archive a Managed Agents session right after it finishes?**

Check the stored status first. In Claude Managed Agents, the stream's `session.status_idle` event arrives slightly before the queryable status changes, so an immediate archive or delete can return a 400. This TypeScript code for the beta sessions API polls up to 10 times, 200 ms apart:

```ts
let s
for (let i = 0; i < 10; i++) {
  s = await client.beta.sessions.retrieve(session.id)
  if (s.status !== 'running') break
  await new Promise(r => setTimeout(r, 200))
}
if (s?.status !== 'running') {
  await client.beta.sessions.archive(session.id)
}
```

Should the session still be `running` after those roughly 2 seconds, skip the archive and either let it settle or escalate. Poll the same way before a delete. An open workflow run needs more care: have it stopped or let it end first.